**Decision guide: choosing a skill for a reporting question in Business Context Skills - Automations.app**

The Claude marketplace lists a plugin called Business Context Skills - Automations.app, which bundles 12 business context skills. Its stated range runs from shared business knowledge, KPI (key performance indicator) definitions and targets to account mapping, audience context, currencies, reporting rules, privacy and AI-agent analysis. The questions below point to three of the skills, based on what the plugin's listing says each one does.

**Is the question about how businesses and accounts relate to each other?** Choose `business-context-account-mapping`. It builds what the listing calls a safe mapping of five things: businesses, client workspaces, source accounts, properties and permitted reporting groups.

**Is the question about who counts as part of an audience?** Choose `business-context-audience-segments`. It drafts business audience definitions along with segment inclusion rules for use in analysis. The skill does this without profiling individuals or exposing personal information.

**Is the question about money or time conventions in a report?** Choose `business-context-currency-timezone`. It specifies the reporting currency, the FX (foreign exchange) source and date, the time zone and the calendar cutoffs. It does so without silently combining incompatible metrics.

All three descriptions carry a limit as well as a task. The mapping covers reporting groups that are permitted, the audience work stays away from individual profiles and personal information, and the currency and time zone work avoids merging incompatible metrics without saying so.